Disputes and chargebacks, along with repeat purchase rate, are customer sentiment measures in the growth-pulse skill of Anthropic's small-business plugin. By default, disputes and chargebacks are green under 0.5% of transactions, yellow at 0.5% to 1%, and red above 1%. Repeat purchase rate has only two levels: green when flat or improving, and red when down more than 10% versus the prior period. The defaults should be tuned to the owner's actual targets.